# Bug report: the plugin catalog page shows ghosts and has holes

**Component:** an internal catalog for a Claude Enterprise organization, built by replaying plugin events from the Compliance API Activity Feed.

**Symptom 1: plugins that no longer exist are still shown.** The catalog removes a row only on `claude_plugin_deleted`. That event fires when a plugin is deleted on its own, through the Plugins API or in claude.ai. Four other paths remove plugins with no per-plugin event: a Git synchronization, deletion of the marketplace (a single `marketplace_deleted`), deletion of a member's account, and deletion of the organization. The Plugins API has no deletion report either. A removed plugin is simply absent from the next list.

**Symptom 2: plugins from a Git marketplace never appear.** Rows are inserted on `claude_plugin_created`, which covers uploads (API or claude.ai) and accepted requests to publish. A plugin that a Git synchronization creates emits just `claude_plugin_version_created`. The event `claude_plugin_updated` does not fill the gap, since it marks a new version uploaded to an existing plugin.

**Symptom 3: some events attach to nothing.** Plugin, version, and marketplace IDs in events equal those the API returns, but three cases break a plain join:

- `plugin_installation_preference_updated` gives the plugin's `name` and `marketplace_id`, not its `id`.
- `plugin_version` in `claude_plugin_security_scan_completed` is no version ID and corresponds to no plugin version field.
- An event can name a marketplace the API does not list, for example one holding plugins that Anthropic publishes.

**Proposed fix.** On a schedule, page through `GET /v1/organizations/plugins` until `next_page` is `null`, add the rows that are new, and drop those that are gone. Keep events for history, and tolerate the unmatched ones.